# Review comments on a Python tile downloader

A teammate submitted this function for a client of Anthropic's Access Transparency transparency log, a beta part of the Compliance API. It fetches hash tiles, which are blocks of concatenated 32-byte SHA-256 hashes served as `application/octet-stream`. Clients built for the C2SP tlog-tiles specification compute proofs themselves from these tiles.

```python
import os
import urllib.request

BASE = "https://api.anthropic.com/v1/compliance/transparency_log/tile"
cache = {}

def get_tile(level, index, width=None):
    path = f"{level}/{index}" + (f".p/{width}" if width else "")
    if path not in cache:
        req = urllib.request.Request(f"{BASE}/{path}", headers={
            "x-api-key": os.environ["ANTHROPIC_COMPLIANCE_ACCESS_KEY"],
            "anthropic-version": "2026-10-21",
        })
        cache[path] = urllib.request.urlopen(req).read()
    return cache[path]
```

**Comment 1: path format.** The route is `GET /v1/compliance/transparency_log/tile/{level}/{index}`, and the `.p/{width}` suffix for a partial tile is right. However, `index` is inserted without formatting. Addressing follows the tlog-tiles grammar exactly, and large trees use a form such as `x001/234`, so add an encoder.

**Comment 2: caching.** The dictionary stores everything. That suits full tiles, which never change and arrive with `Cache-Control: private, max-age=604800, immutable`. Partial tiles are replaced as the tree grows and arrive with `Cache-Control: private, no-store`, so keep them out of the cache.

**Comment 3: no fallback.** A tile can fill after the caller chose `width`. From then on, the partial address can answer `404` although the full tile exists. Handling this is the client's responsibility: catch the `404` and request the same path without the suffix.

**Comment 4: one exception for all errors.** Separate the status codes. A `400` means that `level`, `index` or the width is malformed, which points to the path builder. A `404` also answers a tile position beyond the current tree size, so the fallback request can itself fail.